**I figured I could attach a GitHub repo and a couple of uploaded files to a session no matter where the sandbox runs. Does that hold once I self-host?**

It doesn't. In Claude Managed Agents (beta), self-hosted sandboxes accept a single kind of session resource: `memory_store`. When a session on a self-hosted environment includes a `file` or `github_repository` resource, the API rejects it with a 400 error.

Scheduling the work doesn't get around the limit, because scheduled deployments that target a self-hosted environment are held to the same rule. Leave `file` and `github_repository` resources out of these sessions. If a session needs its own input files, you stage them for the session instead of attaching them as resources.